**Q: What's the checklist for getting Claude API calls out of a `limited` Managed Agents sandbox?**

For Claude Managed Agents (beta), where the Claude API rejects some calls from `limited` cloud sandboxes, work through six steps in order:

1. Locate the keys your sessions use and the sandbox code that calls the Claude API with each one.
2. Work out which organization each key belongs to.
3. Write down the calls that have to move.
4. Move those calls out of the sandbox.
5. Delete, from the places you searched, every API key owned by another organization.
6. Run the original search again.

The last step passes when two things hold: sandbox code no longer makes any call on your list, and none of another organization's API keys is left behind.